A prefix like `global.` or `us.` in front of a Claude model ID belongs to requests on the `bedrock-runtime` endpoint of Amazon Bedrock. On that endpoint, a developer takes the base Bedrock model ID, adds the prefix, and passes the combined string to select the model:

```text
global.anthropic.claude-opus-5-5
```

Here the base model ID is `anthropic.claude-opus-5-5`. The prefixed form is called an inference profile ID.